Kenji's writing tool lets authors reword earlier messages and carry on from there. He wants to spot cases where Claude's earlier thinking no longer matches the edited history but was passed along anyway.

The beta Messages API (`POST /v1/messages`) flags these cases in the response's `input_transformations` array, which requires the header `anthropic-beta: thinking-binding-controls-2026-08-01`. A `thinking_mismatch_allowed` entry reports a `thinking` or `redacted_thinking` block that failed the conversation check but was still shown to the model, because that check is not enforced for the request.

```json
{"type": "thinking_mismatch_allowed", "path": "messages.1.content.0", "reason": "prefix_binding_mismatch"}
```

Today the `reason` is always `prefix_binding_mismatch`. It means the conversation before the block differs from the one it was created in, or that the block carries no record of one on a model that requires it.